Three settings in a Claude Team organization's Organization settings > Capabilities apply to the unified Claude experience by removing options when turned off. With Allow "Skip all approvals" mode off, users can't choose "Skip all approvals" for scheduled tasks and the built-in browser. With Allow "Automatically approve" mode off, "Automatically approve" doesn't appear in users' mode selector. With Scheduled tasks off, scheduled tasks that run remotely are disabled for the organization.